Proving who you are to the Admin API, when you configure an Amazon S3 bucket for Enterprise Frontier Safeguards (EFS, in beta) customer-owned storage, takes a credential that meets two conditions. Its owner is an account with the admin role, and it is an access token carrying the `org:admin` scope. For the `ant` CLI and the Anthropic SDKs, place that token in the environment variable `ANTHROPIC_AUTH_TOKEN` and clear any API key, since an API key wins when both are present.

```bash
export ANTHROPIC_AUTH_TOKEN="<org:admin access token>"
unset ANTHROPIC_API_KEY
```